**`Task(AgentName)` and `--tools` in Claude Code 2.1.0**

`Task(AgentName)` is a syntax added in Claude Code 2.1.0 for disabling specific agents. It can be used in the permissions of settings.json or with the `--disallowedTools` CLI flag:

```
Task(AgentName)
```

The `--tools` flag gained support in interactive mode in the same release, where it restricts which built-in tools Claude can use during interactive sessions.